The stop reason `"schema_enforcement_failed"` marks a Claude Opus 5.6 or Claude Sonnet 5.6 response whose structured output never matched its JSON schema, yet the Claude API delivers it with HTTP status 200. That response is billed, and the Batches API lists it as `succeeded`. Since the SDKs neither retry it nor raise an API error, detection falls to the application (Amazon Bedrock differs and returns a 400 or a stream `error` event). In Python:

```python
if response.stop_reason == "schema_enforcement_failed":
    ...  # discard this response
```